Can a team count on its own key to protect a research preview feature that Anthropic's coverage documentation for Claude Platform never mentions? It can't, since unlisted beta and research preview features might have no coverage. The published list of disabled or altered features is also non-exhaustive. Anthropic advises going over that list as a team ahead of setting up customer-managed encryption keys (CMEK).